Updating Claude Code to version 2.1.331 or later does not by itself switch on the experimental feature in which Claude bundles related tool calls into a single piece of JavaScript. It remains off until the user chooses to enable it, for example by starting a terminal session with `CLAUDE_CODE_EXPERIMENTAL_CODE_MODE=1 claude`. Anthropic described this off-by-default status in its November 23, 2026 changelog entry on the feature, which is named Code Mode.